An engineer about to deploy a Claude Enterprise MCP tunnel stack needs values that an Owner produced in claude.ai: the tunnel ID, the domain, a connect token and, unless the engineer uses their own certificates, a setup token. The ID and domain are simply given to the engineer, whereas the tokens should arrive by way of the organization's secrets manager. This transfer is the handover that closes the Owner's tunnel creation steps.